A snippet copied from an old tutorial finds its way into a car dealership's listing tool, which loads a vehicle photo from disk before asking Claude to describe it. The line builds the path with `path.join(__dirname, ...)`, and the file is an ES module written in TypeScript. The first real run dies before any request is sent.

`__dirname` and `__filename` are undefined in ES modules. Using either fails at runtime with `ReferenceError: __dirname is not defined`. For that reason `path.join(__dirname, ...)` should never appear in an ESM `.ts` file that reads local files for the Claude API.

Two replacements exist. A bare relative path reads from the current working directory, and `import.meta.url` yields the script's directory:

```typescript
fs.readFileSync("./sample.png"); // relative to the working directory

const here = path.dirname(fileURLToPath(import.meta.url)); // the script's directory
```